**Q: I want a complete list of files people dropped into Claude Code sessions, with sizes. Can the compliance feed give me that?**

It gives you part of that picture, but not a guaranteed complete list. The `ccr_session_file_added` activity in the Compliance API feed (GET `/v1/compliance/activities`) records that a user added a file to a Claude Code session, which is identified by `session_id`, for example "cse_01HX...".

There are two gaps to plan for. First, not every file added to a session produces this activity, so the events can undercount the files. Second, `size_bytes` gives the file's size in bytes but is omitted if the size is not known. Treat a missing `size_bytes` as unknown, not as zero, when you add up sizes.